Xcode 27.1 or later, together with its iOS simulator runtime, is what supplies the iPhone Duo simulator to the iOS Simulator pane in Claude Code Desktop (public beta, macOS). For Xcode 27.1 the matching runtime is iOS 27.1, and it can be downloaded from Xcode's Components settings if it's missing. On a Mac with more than one Xcode installed, the pane uses the install that `xcode-select` points at, so that install has to be 27.1 or later. This command prints the selected install's Developer folder:

```bash
xcode-select -p
```